**Decision guide: SDK helper or manual assembly for streamed Claude tool input**

Streaming a tool call from the Claude Messages API involves two jobs. One is reacting to each fragment of input as it arrives, for example by printing it. The other is assembling the fragments into the complete input. The jobs are independent, so decide them separately.

*Your SDK has an accumulator helper and you only want live output.* React to the fragments and let the helper assemble them. In the Anthropic Python SDK, with `stream` opened by `client.messages.stream(...)`:

```python
for event in stream:
    if event.type == "input_json":
        print(event.partial_json, end="", flush=True)
final_message = stream.get_final_message()
```

*Your SDK has no helper, or you want full control over assembly.* Follow the manual contract. Begin with `input_json = ""` at a `content_block_start` whose type is `"tool_use"`, extend it with `input_json += event.delta.partial_json` at every `content_block_delta` of type `"input_json_delta"`, and parse it at `content_block_stop`.

In Python, the manual route uses `tool_inputs: dict[int, str] = {}` with `event.index` as the key. An entry starts as `""` when `event.content_block.type == "tool_use"` on the start event, and it grows by `event.delta.partial_json` when `event.delta.type == "input_json_delta"`. At the stop event, if `event.index in tool_inputs`, call `json.loads` within `try` and catch `json.JSONDecodeError`. Fine-grained tool streaming, enabled per tool with `eager_input_streaming`, makes that guard necessary because it skips validation.